A line such as the following tells Claude four things about a tab: its identifier, its title in quotes, its URL in parentheses, and that it is the active one.

```text
  • tab_id tab-1: "Documentation" (https://example.com/docs) (current)
```

Inactive tabs get the same two-space-indented line without `(current)`, and all lines follow the heading `Available tabs:`. With zero tabs, the whole text is `No tabs available`. The Claude API generates this output from the `browser_state` tab report when your executor answers `list_tabs` in the browser use tool (`browser_toolset_20260801`).